`BetaTelemetryDestinationTracesParams` is the request-side object for trace settings in the Claude API's beta Telemetry Destinations endpoints. It carries the settings for the traces that a telemetry destination (an OpenTelemetry destination registered for the organization) receives, as a create or update request sets them. An omitted field behaves differently in the two requests: on create it takes its default, and on update it keeps its stored value.

```
POST /v1/organizations/telemetry_destinations
POST /v1/organizations/telemetry_destinations/{destination_id}
```

The first line is the create request and the second is the update request.